**Q: I've been in application security for years. I heard Anthropic's trends report says agents turn every engineer into a security engineer, so specialists won't be consulted anymore. Is that what it claims?**

Only the first half. Anthropic's 2026 Agentic Coding Trends Report predicts that security knowledge will become democratized: with improved agents, any engineer can become a security engineer capable of delivering in-depth security reviews, hardening and monitoring. It notes that such work previously required specialized expertise. The report doesn't say specialists drop out. It states that engineers "will still need to consider security and consult with specialists." The change it expects is that building hardened and secure applications will become easier.